**Worked example: an accountant's month with the Wflow plugin**

An accountant whose company approves documents in wflow.com adds the Wflow plugin from the Claude marketplace. The plugin supplies agent skills for wflow.com document approval workflows, and it requires the wflow MCP server, connecting to mcp.wflow.com. The accountant has two jobs in mind.

**First job: invoices that are not in wflow.com.** The company receives regular invoices for rent, energy, licences and services. The accountant wants to know which of these recurring received invoices are missing in wflow.com for the month, so that the costs can be recorded as accruals, that is, booked before the invoice is in hand. The missing-recurring-invoices skill, written for accountants, does this search. It identifies the regular invoices missing for that month and prepares an Excel file as the basis for accruals, with fields such as amount, cost centre, contract and activity.

**Second job: history for documents in the "Sent to ERP" state.** Several documents have reached the "Sent to ERP" state, whose identifier is SentToERP. ERP stands for enterprise resource planning. The accountant wants each of these documents to carry a record of what happened to it. The audit-trail skill generates an audit-trail PDF, which is the document's event history, through the wflow MCP. It then attaches the PDF to each document as a regular attachment.

The two skills leave different outputs: missing-recurring-invoices produces an Excel basis for accruals, while audit-trail adds a PDF to the SentToERP documents in wflow.com.